**Choosing the key that accepts a suggested prompt**

Claude Code users who preferred a different key for accepting a suggested prompt could remap it from January 5, 2027, when version 2.1.359 came out. The change is made in the `keybindings.json` file, under the context named `PromptSuggestion`. The identifier to assign the new key to is `promptSuggestion:accept`.